Does sending Safety Cases to your own bucket mean that Anthropic holds no record of them? It doesn't. Regardless of the delivery destination, Anthropic maintains a record that its authorized personnel are able to read, with prompts and responses absent from it. What the record covers is Safety Correspondence, the Enterprise Frontier Safeguards (EFS, beta) term for Safety Cases, Safety Notices, and your Safety Case Responses.